**Anthropic Ruby SDK 1.71.0: `proxy`, `url_sources` and beta compaction**

`proxy` joined the client options of the Anthropic Ruby SDK in version 1.71.0, released on 2026-09-15. The same version added `url_sources` to the web fetch tool and a `workspace_id` parameter to the user profiles methods. Two further additions were marked beta: the compaction parameter with signed compaction blocks, and `thinking_mismatch_allowed` entries in `input_transformations`.